Requests to Claude's Messages API that left nucleus sampling unset got a default of 0.99 from May 22, 2025, whichever model they called. The earlier default had been 0.999, and Anthropic lowered it to raise the quality of answers and cut down on tool errors. An application that preferred the old setting could restore it by passing 0.999 explicitly. The parameter that takes this value is `top_p`.